**Memo to maintainers: upgrading the Anthropic PHP SDK in apps that use Amazon Bedrock**

Before any of our PHP apps on Bedrock moves from 0.x to 1.x of `anthropic-ai/sdk`, its owner should look up which Claude model it calls. From 1.0.0 on, the SDK sends API version `2026-10-21`, and Bedrock accepts that version for Claude 4.7 and later only.

*Apps on a model older than Claude 4.7* do not upgrade. Their constraint stays on the 0.x line:

```bash
composer require "anthropic-ai/sdk:^0.61"
```

*Apps on Claude 4.7 or later* may upgrade. The client for Bedrock's Messages-API endpoint is `MantleClient`:

```php
use Anthropic\Bedrock\MantleClient;

$client = new MantleClient(awsRegion: 'us-east-1');
```

Owners of these apps should confirm three more points.

First, `aws/aws-sdk-php` has to be among the Composer dependencies. `MantleClient` reads AWS credentials from the environment and needs that package to do so.

Second, a model change made during the upgrade must respect what this client carries. Bedrock IDs start with `anthropic.`, as in `'anthropic.claude-opus-5-5'`. Claude Opus 5.6, Claude Sonnet 5.6, Claude Fable 5.2 and Claude Mythos 5.2 are not available through `MantleClient`, so none of them is a valid target.

Third, upgrading is no reason to delete hand-written tool or schema code. Through at least version 1.22.0, `MantleClient` has no `->beta` and does not take the SDK's `StructuredOutputModel` classes, the helpers for structured output. Tool use therefore stays on a manual tool loop written in the app, and structured output stays on a raw schema. `Foundry\Client` for Microsoft Foundry has the same two gaps.